**Why a strict enum can break a plugin tool**

Mapping API responses onto a fixed enumeration that rejects anything outside its list is risky with the Plugins API for Claude Enterprise organizations. A new component type, scan field value, error code, `reach`, or marketplace `source` can arrive whenever Anthropic adds one. Give the parser a fallback that accepts an unfamiliar string instead of throwing. That is the API's rule for unrecognized values, and it covers all of its string values.